**Comparison: Pagination, Bulk Export and Reconciliation Skills for Search Console**

Three skills in the Claude marketplace plugin GSC (Search Console) Optimizer - Automations.app deal with extracting Google Search Console data and checking it. They differ in the action they take and in the material they act on, as the plugin's listing describes them.

| Skill | Action | Works on | A stated use |
|---|---|---|---|
| `gsc-api-bounded-pagination` | Plans | A reproducible daily Search Analytics extraction | Paginated query results |
| `gsc-api-bulk-export-contract` | Audits | An already authorized Search Console bulk-export dataset | Large exports |
| `gsc-api-completeness-reconciliation` | Reconciles | Chart totals, aggregate API requests, dimensional rows and CSV exports | Counts that disagree |

The pagination skill is the planning tool of the three. Its plan uses `rowLimit`/`startRow` pagination, meaning that results are retrieved in successive portions, and it also sets out a request budget, retry boundaries and deduplication boundaries.

The bulk-export skill carries a condition in its description: the dataset under audit is one whose authorization is already in place. Within that dataset it examines daily partitions, table grain and missing exports, and it also covers cost-safe query planning.

The reconciliation skill works across several views of Search Console data instead of a single extraction or dataset. Four concepts are kept distinct when it compares those views: privacy omissions, row caps, aggregation and sampling.

Both the pagination and bulk-export descriptions refer to a daily unit, a daily extraction in the first case and daily partitions in the second. Each also mentions a form of resource planning, with a request budget for pagination and cost-safe queries for bulk export.